**Q: I want structured output and streaming together in the Anthropic Python SDK. Can't I just add `stream=True` to `messages.parse()`?**

No. `parse()` always performs a non-streaming request. Its `stream` argument never worked in the `0.x` releases, and v1 removed it from both `messages.parse()` and `beta.messages.parse()`. Use the streaming helper `messages.stream(...)`, which supports the same structured output types:

```python
with client.messages.stream(..., output_format=Order) as stream:
    for event in stream:
        ...
    order = stream.get_final_message().parsed_output
```

`Order` is the class that describes your output. The loop receives events as they stream in, and the parsed object is available as `parsed_output` on the final message.